Compressed software development life cycle (SDLC) timelines and faster manufacturing research and development (R&D) are the two results that Anthropic links to AI-native semiconductor workflows. In Anthropic's account, the builders of such workflows are leading hardware and software engineering teams, which it describes as "moving beyond autocomplete." This claim appears in the company's description of its on-demand webinar with the Applied AI team, "Claude Code for Semiconductor Teams."